The monthly recap in Claude, the usage summary on the Reflect page for Free, Pro, Max and Ultra plans with memory on, is scoped to a single account. If you use more than one Claude account, each account's recap covers that account only. A stat such as total conversations therefore leaves out whatever you did while using your other accounts.